**The container ID in Programmatic Tool Calling**

The container ID identifies the code execution container in which Claude's code runs during Programmatic Tool Calling (PTC), used through the beta messages API of the Claude API. Passing it back with later requests is necessary only for stateful workflows, such as a multi-step agent loop. Single-turn workflows do not require it. The Python agent in the Claude Cookbook tutorial of November 24, 2025 is stateful, so it includes the ID in `client.beta.messages.create` whenever `container_id` is defined:

```python
extra_body={"container": container_id} if container_id else None
```